**Q: What does the telemetry mod in Claude Code actually do? Does it just listen in on analytics calls?**

It does more than listen. A mod is a Claude Code plugin whose behaviour lives in a hooks module, and `telemetry` is one of the mods built in. It implements plugin analytics as a plugin: its hooks on `telemetry.log` and `telemetry.mark` are what those two events do. The implementation is built over the nouns (the members of `$`) that the mod's `engine.create` step is handed. If the engine has no `$.telemetry` of its own, that same `engine.create` step adds the noun, so the `log` and `mark` calls exist on that engine too.